SDK tracing is the form of OpenTelemetry tracing on Claude Platform that is configured in application code. Setup has two steps: install the Anthropic SDK, then register a tracer provider. No permission is required for it. API tracing, the other form, differs on both points, since it is configured in the Claude Console or with the Admin API and needs Admin permission.